**Worked Example: One 20 ms Chunk of Zoom Video SDK Audio**

The `VirtualMic` class in the Zoom plugin's Send Raw Audio example (Anthropic's knowledge-work-plugins repository) streams audio to the Windows Video SDK in small chunks. The numbers follow from the required format, which is uncompressed PCM, 16-bit signed, one channel, little-endian, at exactly 32000 Hz.

At 32000 samples per second, 20 ms holds 640 samples. Each 16-bit sample takes two bytes, so a chunk is 1280 bytes:

```cpp
const int SAMPLES_PER_CHUNK = 640;
const int BYTES_PER_CHUNK = SAMPLES_PER_CHUNK * sizeof(short);
auto chunkInterval = std::chrono::milliseconds(20);
```

The loop condition is `while (m_sending && m_sender)`, where `m_sending` is the sending flag and `m_sender` is the `IZoomVideoSDKAudioSender*` supplied by the SDK. Each pass begins by noting the time with `auto startTime = std::chrono::steady_clock::now();`, fills the buffer and sends it, with `SAMPLE_RATE` equal to 32000:

```cpp
ZoomVideoSDKErrors err = m_sender->send(
    buffer,
    BYTES_PER_CHUNK,
    SAMPLE_RATE
);

if (err != ZoomVideoSDKErrors_Success) {
    std::cout << "Audio send error: " << err << std::endl;
}
```

A result other than success is printed. The pass then waits out whatever remains of its 20 ms:

```cpp
auto elapsed = std::chrono::steady_clock::now() - startTime;
auto sleepTime = chunkInterval - elapsed;
if (sleepTime.count() > 0) {
    std::this_thread::sleep_for(sleepTime);
}
```

Suppose filling and sending took 3 ms. The remainder is 17 ms, and the thread sleeps that long. Had the work taken 22 ms, the remainder would be negative, so the loop would skip the sleep and begin the next chunk at once.